`Ctrl+S`, `Ctrl+T`, `Ctrl+R`, `Shift+↑`/`Shift+↓` and `Ctrl+X` organize the session list in Claude Code agent view, the research-preview screen opened with `claude agents`.

- `Ctrl+S` switches grouping between state and directory.
- `Ctrl+T` pins or unpins the selected session.
- `Ctrl+R` renames it.
- `Shift+↑` and `Shift+↓` reorder it.
- `Ctrl+X` stops it, and a second `Ctrl+X` within two seconds deletes it.

Shortcuts may change while the feature is in preview.